Token reuse in Claude Tag's Federated agent access applies to a session's requests to the same gateway. Claude keeps sending the same identity token for about five minutes, which is half the token's 10-minute lifetime, or until the gateway answers 401 to it (current behavior, may change). A busy session can use many tokens at the same time. As a result, a gateway sees both repeated and new `jti` values.